Children listening to a bedtime story app hear Claude's text read aloud as it streams in. If the flow stalls partway, silence lasts for minutes before the Ruby backend reports a failure. The developer wants to notice a stall within half a minute while letting a healthy story run long.

`stream_idle_timeout` in the Anthropic Ruby SDK measures exactly that gap: how long a stream that has started may go with no data before it fails. The default is 5 minutes. The value is in seconds, `nil` removes the limit, and it can be set on the client or in `request_options`.

```ruby
anthropic = Anthropic::Client.new(stream_idle_timeout: 30)

stream = anthropic.messages.stream(
  max_tokens: 1024,
  messages: [{role: "user", content: "Tell a story about a sleepy owl."}],
  model: Anthropic::Model::CLAUDE_OPUS_5_6
)
stream.text.each { |text| print(text) }
```

Setting `timeout` would do something different, because it ends any stream that runs longer than its value.